The any-model rules for Claude prompt cache duration are based on the gaps between consecutive requests in a conversation. Turns seconds apart call for the 5-minute default. If about 1 gap in 20 or more lands between 5 minutes and an hour, and few gaps exceed an hour, use the 1-hour duration. If about 60% or more of the pauses longer than 5 minutes also run past an hour, return to the 5-minute default. A rule that names a specific model, such as Claude Opus 5.5 or Claude Fable 5.2, overrides these.